Rakuten used Claude Managed Agents to ship enterprise agents across product, sales, marketing and finance, according to Anthropic's April 8, 2026 announcement. The agents plug into Slack and Teams, where employees assign them tasks and get back deliverables like spreadsheets, slides and apps. Anthropic reported that each of Rakuten's specialist agents was deployed within a week.